**Q: No MCP server installed. Will the clinical-trial-protocol-skill do its research some other way?**

No fallback is available. The clinical-trial-protocol-skill, from the anthropics/life-sciences repository, requires an MCP server for protocol research. A missing or unavailable server is detected in Step 1, the step that researches similar trials, FDA guidance and published protocols. At that point the skill displays an error along with installation instructions. Once you have installed the MCP server, the skill lets you retry. Step 1 is part of both Research Only mode and Full Protocol mode, so the requirement applies whichever mode you select.